**Q: We have a managed file-tools MCP server in Claude Desktop. During SSH sessions it keeps reading the laptop's files instead of the remote server's. How do we point it at the remote files?**

That behavior is expected. A managed local (stdio) MCP server runs on the device even in an SSH remote session, so its tools read and write the device's files. To get it working on the host's files, change how you deliver it. If only Code sessions use the server, put it in a plugin from one of your organization's plugin marketplaces instead of listing it in `managedMcpServers`. Claude Desktop copies such a plugin to the host over SFTP, and its server runs there. Review secrets and tool policy before you make the move.